`recurrence` and `escape_occurred` are two fields of the claude-for-manufacturing plugin's supplier-caused flag that change how urgently `supplier-quote-request` acts. The contract's worked example sets them as follows:

```yaml
recurrence: recurrence_prior_capa_failed
escape_occurred: true
```

The first value records a recurrence after a closed CAPA (corrective and preventive action), which the contract calls a materially more serious finding than a first occurrence. The second records an escape, meaning that nonconforming parts reached a customer, who already has them.